**Listing connectors without an Enterprise Admin API key**

An inventory script that only reads a Claude Enterprise organization's connectors and connector requests can use a Compliance Access Key, a change dated December 9, 2026. The key calls the Admin API's Connectors API, a beta at that time for Claude Enterprise. To see which approvals, denials and blocks Enterprise Admin API keys made, query the Activity Feed of the Compliance API. The scope the Compliance Access Key needs for the connector reads is `read:compliance_org_data`.